**What gets written first in a differentiated lesson file**

Before authoring the rest of `differentiation.json`, Claude is instructed by Anthropic's k12-lesson-differentiation skill to set down the lesson's identity and its reusable content. Four identity fields are mandatory: `subject`, `grade`, `standard_code` and `standard_text` (the standard word for word). A `duration` may be added. Tier tasks each receive a separate key such as `t1` or `t2`, the exit ticket is keyed `exit_ticket`, and vocabulary, sentence supports and misconceptions are composed as blocks. All of this lives in the block named `shared`.